**Q: Pairing Claude Opus 5.6 with a Claude Haiku 5.5 worker in Claude Managed Agents. My idea was to have Opus read the documents carefully and let Haiku write the final summary. Sensible?**

Reverse it. In a multiagent session (beta), the large coordinator model spends its tokens on planning, checking and synthesis, and the small worker model does the bulk reading. Reading is heavy on input tokens and light on hard reasoning, and the worker is billed at its own model's rates, so that volume belongs on Claude Haiku 5.5.

Spell the split out in the coordinator's `system` prompt: plan the work, delegate each independent reading-heavy question to the worker as one self-contained task, run several in parallel, and keep verification and the final synthesis for itself. Leave `web_fetch` and `web_search` enabled on the coordinator so it can verify sources.